**Getting a 400 on every `user.message` to an idle Managed Agents session. Retrying doesn't help. What should I check?**

Check whether the session is paused at its budget. List the session's events, find the most recent `session.status_idle` event and read its `stop_reason`. If the value is `budget_reached`, further `user.message` events return a 400, and the session resumes only when you change or remove the budget. A budget amount is in cents, so "500" is $5.

The event list is where the reason lives. The `session.status_idled` webhook payload holds only the type and IDs, and the session object has no `stop_reason` field. Note the two spellings: `session.status_idled` is the webhook type, and `session.status_idle` is the session event.